**Does the earnings command in anthropics/financial-services only report whether a company beat or missed, without getting into reasons?**

That isn't how it is specified. A beat or miss means results came in above or below consensus estimates, and the earnings command in the equity-research plugin of Anthropic's anthropics/financial-services repository requires more than the label. Revenue is compared with consensus and the gap is quantified as "Beat/Miss by $X or X%". EPS (earnings per share) gets the same treatment, in dollars or percent. Key segment performance is measured against expectations. The last item in the beat/miss list is "Explain WHY results differed", with the word capitalized, so an explanation of the causes is a required part of the analysis.